$0.50 / $2.50 per million tokens (MTok) is the price that long prompts pay on the current Haiku, and "long" means more than 100K tokens. Anything up to and including 100K tokens costs $0.10 / $0.50 per MTok instead. The model with this split is Claude Haiku 5.5. A 40K-token prompt therefore falls in the lower tier, while a 250K-token prompt, although well inside the 1M context window, falls in the higher one.